**Replacing the built-in SOCKS proxy for sandboxed commands**

Out of the box, SOCKS traffic from the Claude Code sandbox goes through a proxy that Claude Code starts itself. You can swap in a SOCKS5 proxy of your own that listens on a local TCP port, for instance 8081. Doing so hands filtering over to that proxy, so Claude Code's domain lists and network prompts no longer cover the traffic it receives. The key for this is `sandbox.network.socksProxyPort`:

```json
{"sandbox": {"network": {"socksProxyPort": 8081}}}
```